Before recreating an older scheduled task in Claude Cowork, look at the existing scheduled tasks, because a version that already moved to the cloud continues to run. The legacy tasks that stop are the ones still saved on the computer. This situation concerns scheduled tasks created in Dispatch, and it takes effect when Dispatch turns off for the person's account.